**Our service has fallback logic for refused requests. Which refusal and safeguard features carry over to Claude Models on Google Cloud (Anthropic managed), and at what maturity?**

Streaming refusals and classifier refusals are both supported, without a beta label, on this offering (the Claude API run by Anthropic and accessed through a Google Cloud project). The three fallback features tied to classifier refusals are in beta: client-side fallback, server-side fallback and fallback credit.

Enterprise Frontier Safeguards is available in beta too. That includes Enterprise Frontier Safeguards for customer traffic and the Safety Cases API, each also beta. When you map your fallback logic to specific models, check **Availability** on each feature's page, since that is where model support is listed.